`AADSTS50001` and `AADSTS500011` are the two codes for Microsoft Entra ID's "resource not found in tenant" error. The managed identity endpoints return `AADSTS50001`, and the Entra token endpoint returns `AADSTS500011`. During Claude API federation setup, a token request fails this way when the requested audience does not exist in the tenant as an app registration with a service principal. Create one app registration to represent the Claude API audience, and every workload in the tenant can request tokens for it.